**`view_range` and output caps in the memory tool**

`view_range` is the parameter of the memory tool's `view` command that lets Claude read part of a file. It becomes useful when an application on the Claude API limits the number of characters that one `view` call returns, because Claude can then page through the remainder. That output cap is an option to consider. Separately, the application should keep track of the size of each memory file and set a ceiling on its growth. Both jobs fall to the application, since it executes every file operation that Claude requests.